A platform engineer at a logistics firm keeps the company's infrastructure in Terraform and wants a list of every Slack workspace set up in Claude Tag, without copying details by hand. The Anthropic Terraform provider has a data source for this, `anthropic_beta_claude_tag_slack_workspaces`. It returns the workspaces as `items`, a read-only list.

All four of its arguments are optional: `betas`, `include_inherited`, `max_items` and `slack_workspace_id`. An empty block is therefore enough:

```hcl
data "anthropic_beta_claude_tag_slack_workspaces" "all" {}
```

`terraform init` installs the provider from the Terraform Registry for a configuration that uses `source = "anthropics/anthropic"`. That is the only official source address, and a provider installed from any other address could read her Anthropic credentials. The provider is in public beta, so breaking changes may require her to update the configuration later.